**A pairing session on an app with two Claude clients**

Mara maintained an app with two Claude SDK clients. Both used client-side fallback, the beta middleware that retries refused requests on a list of fallback models. One client listed three models and the other listed one.

"The SDK says that the state's index is out of bounds," she told Devon.

Devon asked where the state object came from. Mara had created one and handed it to both clients. "That explains it," he said. "This error means the state was shared with a middleware that has a longer list. Each client needs a separate state."

She suggested dropping the state altogether. Devon advised against it. "The state is what records which model answered. Leave it out and each turn goes back to the first model. Separate it by client, but pass the same object with every request in a conversation."

Mara then pointed to one job that set `fallbacks` on its request and failed before sending. Devon explained that the `fallbacks` parameter and the middleware do the same job, so the SDK raises an error when it sees both. She could delete the parameter, or send that job from a client that has no middleware.

Her last question was how to see the individual attempts. "Add a logging SDK middleware and register it after the fallback middleware," Devon said. "From there it sees every request."